Stopping a trial early does not end its safety and reporting duties. Monitoring of each adverse event runs until it resolves or stabilizes, follow-up proceeds on the protocol's schedule or a shortened one, and a last safety visit is encouraged. Data gathered through the point of termination are entered ahead of a final database lock. FDA and the institutional review board receive the final study report, and where 42 CFR Part 11 applies, the results appear on ClinicalTrials.gov. These post-termination procedures are laid out in the clinical-trial-protocol skill, part of Anthropic's anthropics/healthcare GitHub repository.